**`startSession()` in the Zoom Cobrowse SDK**

`startSession()` is the Zoom Cobrowse SDK method that starts a cobrowse session. The Cobrowse SDK API reference in the Zoom plugin, a partner-built plugin in Anthropic's `knowledge-work-plugins` repository, shows it awaited on the `cobrowse` object created by `new ZoomCobrowse(config)`:

```javascript
const session = await cobrowse.startSession();
// Returns: { pin: string, sessionId: string }
```

The returned object has two fields, `pin` and `sessionId`, and both of them are strings.